**The session behind a personal-connector task**

In Claude Tag (Claude in Slack), a session holds Claude's detailed work on a task that a member approved for their personal connectors, the tools such as calendar or email on their own claude.ai account. Only that member can open the session. The channel thread has a different audience: any result Claude posts there can be read by everyone in the channel. Colleagues therefore see the posted outcome but not the detailed work that produced it.